Who checks that a Google identity token is genuine when a Google Cloud workload federates to the Claude API? Anthropic does it directly, and the Google Cloud project needs nothing further configured for that check. A token from Cloud Run, Compute Engine or another supported surface carries the issuer `https://accounts.google.com`. In Workload Identity Federation (WIF), Anthropic verifies tokens from that issuer by a standard method, OpenID Connect (OIDC) discovery.